A route's target in a Claude Enterprise MCP tunnel is restricted to two kinds of server. The first is an MCP server that requires OAuth. The second, used only when sign-in needs it, is the authorization server for those MCP servers. OAuth sign-in through the tunnel needs that second route under either of two conditions: the authorization server is inside your network, or its source-IP allowlist blocks Anthropic.